**Before and after: tightening the instructions of a PDF Agent Skill**

Below are two drafts of the same passage in `SKILL.md`, the main instruction file of an Agent Skill that Claude loads for PDF work.

**Before**

```markdown
You can use pypdf, or pdfplumber, or PyMuPDF, or pdf2image.
There is also analyze_form.py.
```

**After**

````markdown
Use pdfplumber for text extraction.
For scanned PDFs requiring OCR, use pdf2image with pytesseract instead.

## Utility scripts

**analyze_form.py**: Extract all form fields from PDF

```bash
python scripts/analyze_form.py input.pdf > fields.json
```

Output format:
```json
{
  "field_name": {"type": "text", "x": 100, "y": 200},
  "signature": {"type": "sig", "x": 150, "y": 500}
}
```

**validate_boxes.py**: Check for overlapping bounding boxes

```bash
python scripts/validate_boxes.py fields.json
```
````

**What changed**

The four-library list was confusing. Skills should avoid presenting several approaches unless necessary, so the new draft names one default and keeps a single escape hatch for OCR.

The old mention of `analyze_form.py` left its use open. Instructions should distinguish running a script ("Run `analyze_form.py` to extract fields", the most common intent) from reading it as reference ("See `analyze_form.py` for the field extraction algorithm", suited to complex logic). The new draft supplies the exact command to run.

Each Python script now sits under a "Utility scripts" heading with a name, a one-line purpose and a command, and the extraction script also shows the shape of its output.

The draft leans on pre-made scripts even though Claude could write such code. Bundled scripts are more reliable than generated code, save tokens because the code stays out of context, save time because nothing is generated, and behave consistently from one use to the next.